**Q: Between a strict domain allowlist and locked-down sandbox networking, agent searches can't leave my self-hosted Claude Managed Agents server, can they?**

They can, since neither control touches search queries. Domain lists (`web_tools.allowed_domains` or `web_tools.blocked_domains`) limit which sites agents read, but every query goes to the search service no matter what the list says.

Sandbox network rules don't help either. The inference provider carries out each `web_search` and `web_fetch` call outside your sandboxes, so those rules never apply to them. If queries and URLs must stay under your control, give agents web access through your own MCP server instead of the built-in tools.